250 characters is the longest URL that the web fetch tool on Claude Platform will accept, and anything beyond that comes back with the code `url_too_long`. A link with a very long query string can hit this ceiling. A different failure occurs when the address is badly formed or uses a non-HTTP(S) scheme, such as an `ftp://` link: the tool treats that as invalid input and reports `invalid_tool_input`.